Dani coordinates a house-cleaning crew and now has a new routine for totaling each cleaner's weekly hours. She isn't ready to stop checking it by hand, because she has never seen it get a week right.

The `build-agent` skill in Anthropic's Small Business plugin builds in a test for this. Claude is told to run the new skill against a case whose answer the owner already knows, ideally the exact one she walked through, and to show the output next to what she got by hand. If the two don't match, Claude is to fix the skill and run it again, and not ask her to accept a near-miss. The skill's reasoning is that an owner who has seen a known-good result reproduced will schedule the skill, while one who hasn't will run it manually and check it every time, which saves nothing.